**A task that started in the wrong project**

Kwame juggles a mobile app and a marketing site. One afternoon he typed a task meant for the app, and the session started in the site's folder. All he had done was nudge the mouse across the list, so he began parking the pointer in a corner.

He was in Claude Code's agent view (research preview, opened with `claude agents`) with the list grouped by directory. The dispatch target there is the directory in which the next session starts. Before v2.1.225, moving the mouse over a session in another project silently changed that target. Claude Code v2.1.225 made hovering only highlight the row and leave the target alone. Selecting a row with the arrow keys or a click still changed the target, so on v2.1.225 or later Kwame can move the pointer freely but should notice which row he actually selects.